**Q: Lawstronaut pricing?**

Plans start at $15 per user per month, according to Lawstronaut's listing in the Claude marketplace. The listing writes the price as "$15 per user/month" and presents it as a starting point, so it is the lowest plan price given and it applies to each user. Lawstronaut is a plugin that connects Claude to the Lawstronaut MCP, a Model Context Protocol server for legal data that, by the listing's account, covers 52+ million verified legal records across 170+ jurisdictions.